Hamid planned a surprise anniversary trip with Claude's help and wants only his brother to see the itinerary. He is searching for somewhere to enter his brother's name so the conversation opens for him and no one else.

On Free, Pro, Max, and Ultra plans, Hamid can share a Claude chat through a public link, which shows a snapshot to anyone holding it. There is no way to limit a public link to specific people. Sending it to one person doesn't change its nature: it is still public.

A link passed along privately won't land in search results on its own. His brother, however, can forward it or post it, and anyone who receives it that way can open it. Keeping the trip a surprise depends on what his brother does with the link.